`stream.finalMessage()` resolves to the complete message of a response streamed with `anthropic.messages.stream()`, the streaming helper of the Anthropic TypeScript SDK. It combines with a `"text"` handler, chained on through `.on()`, whose callback receives text as it arrives from the Claude API. One request therefore yields both the live output and the whole message.

```typescript
const anthropic = new Anthropic();

const stream = anthropic.messages
  .stream({
    model: "claude-opus-5-6",
    max_tokens: 1024,
    messages: [{ role: "user", content: "Say hello there!" }]
  })
  .on("text", (text) => {
    console.log(text);
  });

const message = await stream.finalMessage();
console.log(message);
```